`client.Beta.Sessions.Resources.Delete` detaches a resource, such as an attached file, from a Claude Managed Agents session in the Anthropic Go SDK. Its argument order differs from that of the sibling methods `Add` and `List`, which take the session ID positionally. `Delete` takes the resource ID in that position, and the session ID moves into the `SessionID` field of `anthropic.BetaSessionResourceDeleteParams`.

```go
if _, err := client.Beta.Sessions.Resources.Delete(ctx, resource.ID, anthropic.BetaSessionResourceDeleteParams{
    SessionID: session.ID,
}); err != nil {
    panic(err)
}
```